**Troubleshooting repeated benchmark runs in Claude**

These entries concern the exercise in lesson 38, "Run it twice," of the Claude Academy course AI Fluency for Scientists (beta), in which a learner runs a personal benchmark two times.

**My two tables disagree, although I changed nothing.**
Disagreement is what the exercise sets out to measure. As the lesson explains, Claude doesn't give exactly the same answer twice, so one run counts as a single measurement and needs a replicate. An item that differs between two unchanged runs is noise. Save both tables rather than discarding one, because the pair serves as the baseline when a new model is released.

**I ran the benchmark a second time in the same chat.**
In that chat Claude can reread its first answers. Repeat the run in a separate new chat.

**I used a chat that already had a conversation in it.**
Earlier messages can affect the result. Each run belongs in its own new chat.

**Memory was on when I sent the prompt.**
The exercise calls for turning memory off for that chat only, and for doing so before the first message is sent. Start another new chat and set memory first. This applies to both runs. The Help Center has instructions.

**I reworded the prompt for the second run.**
Both chats need the same prompt:

```
Run my benchmark.
```

**I am not sure the reply looks right.**
The expected reply is a table of five items, each marked pass or fail. Claude should ask no questions before giving it.